**Sending raw text plus an uncitable note for cited answers**

To have Claude answer from a piece of raw text, quote it as evidence, and also take account of a side note about it, a developer builds one dictionary for the Claude API. The citable text goes in `source.data`, with the media type `text/plain`. The side note goes in `context`, where it can shape the reply but cannot be cited. Setting `"citations": {"enabled": True}` asks for citations. The result is a plain text document block, written here for the Anthropic Python SDK:

```python
document = {
    "type": "document",
    "source": {
        "type": "text",
        "media_type": "text/plain",
        "data": "<document text>",
    },
    "title": "Loyalty Program Details",
    "context": "<note about the document>",
    "citations": {"enabled": True},
}
```